Elena has just taken over a portfolio of disputes at a manufacturer. After a drafting run she finds emails for only some of her matters, and she wants to know how they were chosen.

The oc-status skill in the litigation-legal plugin, in Anthropic's GitHub repository anthropics/claude-for-legal, drafts status requests to outside counsel and applies a default filter to the matter log, `_log.yaml`. A matter qualifies when all three conditions hold:

- `status != closed`
- `outside_counsel.firm != null` AND `outside_counsel.lead != null`
- either its last update is more than 10 days old, or it has a `next_deadline` within 21 days

The 10-day condition allows time for something to have happened. A closed case, or one without a named firm and lead partner, falls outside the default. If Elena wants drafts for every active matter regardless of recency, she adds `--all`.